**MCP prompts**

Prompts are one of the three core primitives that a Model Context Protocol (MCP) server can expose, together with tools and resources. A prompt is a reusable template that helps structure interactions with a language model. System prompts and few-shot examples are two things a prompt can hold. To retrieve one, an MCP client uses the `prompts/get` method.